**Q: Am I right that the Anthropic SDK for Rust is designed so a new enum value or field from the API doesn't count as a breaking change?**

Yes. Under the repository's CLAUDE.md, public structs and enums are `#[non_exhaustive]` or have private fields, so that a new field, variant or enum value is no break. An enum or a union keeps what it doesn't know in `Unknown`, or in `Other` where the spec allows any text.

The guide also defines the public surface. Anything with a public path from the crate root is public, and new things start as `pub(crate)`. When something public is deprecated, it is marked this way:

```rust
#[deprecated(note = "use …")]
```